Ingrid named a remote machine correctly in its Claude Code managed settings file, with no spaces in the value, yet sessions started from Claude Desktop still report without the name. She supports a third-party Desktop deployment for an engineering group.

Something else may already set the variable. In a session that the desktop app starts, a variable present in the launch environment can take precedence over settings files, so her configured `OTEL_RESOURCE_ATTRIBUTES` may be ignored. Claude Code's debug log can name an ignored variable, which makes it the place to look.

Her deployment type matters too. When a third-party Desktop deployment names an OTLP endpoint (the address that telemetry is exported to) in the environment it provides, that environment carries Desktop's own `OTEL_RESOURCE_ATTRIBUTES`. Ingrid checks whether her deployment does this.